# Worked Example: A Review Session in VS Code with Claude Code 2.1.334

Priya uses Claude Code 2.1.334 in VS Code through Amazon Bedrock, with the panel's new look on. This walk-through shows which changes from that release she meets.

She reloads VS Code with a source file open and types a question straight away. The open file's path goes with that message, although she has not clicked in the file; earlier versions waited for such a click. If she did not want this, the setting `claudeCode.attachOpenFile` would turn it off.

Next she opens the model menu. Her application inference profiles are identified by ARNs (Amazon Resource Names), and the menu shows each as a model family or a short ID. The tooltip holds the full ARN. Older models are folded under "More models".

One of her MCP (Model Context Protocol) servers failed to connect. In the MCP servers dialog, Reconnect is offered before Authenticate for that server.

She then runs a review:

```
/code-review
```

Every finding gets a row of its own with a link to the file. When a tool returns a JSON list of records, the tool row displays it as a table. For work running in the background, a Show output link opens the live output and Stop.

Finally she looks at a usage reset time. She has left the time format setting at its default, so the time follows VS Code's display language.